**When to escalate a refusal for a linked customer**

Rule out two things before contacting Anthropic about a customer whose link is active but whose Claude API requests can't be billed. Is the code exchange less than about 10 seconds old? Then wait until roughly 10 seconds have elapsed and try one more time. Does the request authenticate with an access token issued by a previous connection? Then swap in the current one. Failing both, give Anthropic support or your account team a refused request's ID. This is the `connected` case of 403 `user_profile_billing_not_authorized` in linked billing, a Claude Platform OAuth beta feature.